Tobias handles deployments for a small recruiting agency. A colleague has cloned Zoom's example customer-records app for a trial, and Tobias wants to know which settings to prepare before anyone runs it.

The Zoom plugin, a partner-built Claude plugin, answers this in a reference file in its phone skill. According to that file, Zoom's CRM-Sample app (https://github.com/zoom/CRM-Sample) uses four environment keys:

```
ZOOM_CLIENT_ID
ZOOM_CLIENT_SECRET
NEXTAUTH_URL
NEXTAUTH_SECRET
```

Two of the names start with `ZOOM_` and two with `NEXTAUTH_`. That fits the sample's design as the plugin describes it: users authenticate with Zoom OAuth, and the server alone handles the tokens through `next-auth` callbacks. The plugin lists these as keys observed in the sample, so Tobias can use the list as his checklist for that app's environment.